Responses entering a Claude Managed Agents (beta) sandbox are not redacted by the vault. A client that uses a stored secret to request a session token, as in an OAuth client-credentials grant, therefore receives that token in readable form, even though the secret itself stayed hidden behind a placeholder. The cause is that substitution for `environment_variable` credentials is outbound only. The recommended pattern is for the developer to carry out the token exchange and then save the token it yields as the vault credential.